**Questions and answers on `anthropic_beta_claude_tag_bundle`**

The data source `anthropic_beta_claude_tag_bundle` belongs to the Anthropic Terraform provider, which is public beta software. It reads a Claude Tag Bundle, a named set of access that Claude can use in Slack.

*What has to be supplied?*
One String, `bundle_id`, is required and nothing else is. It is the Bundle's identifier and begins with `capp_`. The read-only `id` attribute returns that same identifier.

*Which values end up in the `anthropic-beta` header?*
They come from three places. The value `experimental-claude-tag-2026-10-21` is always sent by this data source. The provider's own `betas` are sent as well. Finally, the data source's optional `betas` argument, typed as a List of String, contributes any extra values, which add to the other two groups and do not replace them.

*How far do a Bundle's instructions reach?*
They reach every session that can use the Bundle. The read-only `instructions` attribute holds text for Claude that is added to each such session's instructions. When the Bundle has none, the attribute is null.

*Can a Bundle be created or edited outside claude.ai?*
Yes. Creating a Bundle and editing it are both possible through the API as well as in claude.ai.

*Which operations need claude.ai?*
Two of them do: changing a Bundle's connectors and deleting the Bundle. A team that creates a Bundle through the API and later wants to remove it, or wants to give it a different connector, has to do that step in claude.ai.